Window tiling on the Activity Feed of Anthropic's Compliance API means that back-to-back polling windows cover time with no gap and no overlap. It is achieved by reusing each window's `created_at.lt` value as the next window's `created_at.gte`. After a window with `created_at.gte=2026-04-20T07:00:00Z` and `created_at.lt=2026-04-20T08:00:00Z`, the next request starts at 08:00:

```bash
curl --fail-with-body -sS -G \
  "https://api.anthropic.com/v1/compliance/activities" \
  -H "x-api-key: $ANTHROPIC_COMPLIANCE_ACCESS_KEY" \
  -H "anthropic-version: 2026-10-21" \
  --data-urlencode "created_at.gte=2026-04-20T08:00:00Z" \
  --data-urlencode "created_at.lt=2026-04-20T09:00:00Z" \
  --data-urlencode "limit=5000"
```

Clean tiling alone still misses an activity that indexes after its window has closed.